**Defaults for a forecast's decision and audience**

A request for a trial forecast may not say who will read the result or what choice it informs. The Clinical Trial Forecast skill in anthropics/life-sciences has a fallback for each. With no other readers named, `audience` is "drug-development decision makers and clinical-development specialists". With no stated decision, `decision` is what an investor or sponsor would decide on the forecast. Both sit beside `goal`, `scope_note`, `sections` and `flip_criteria` (the evidence that would materially change the forecast) in the `report` field of `project.json`.